A team lead at a photo-editing app company is updating the onboarding guide for new marketers. The guide gives an older command for following an app's keyword rankings, and he notices that a second command seems to do the same job. He wonders which one to document.

In the AppFollow AI Toolkit plugin listed in the Claude marketplace, `/aso-analysis` was renamed to `/keyword-tracking`. The old name remains listed as an alias, and the listing warns that this alias will be removed in a later release. The guide should therefore use the new name:

```
/keyword-tracking
```

This command tracks an app's keywords over time, with a full review as the baseline and weekly check-ins on what moved. It is separate from `/aso-audit`, a similarly named command that runs a read-only audit of one app.